The key behind a city library system's staff-signup tool holds one permission, `write:members`. Branch managers now ask for a role picker on the form, and the developer wants to know how far that key reaches.

In a Claude Enterprise organization, the Admin API call `POST /v1/organizations/invites` accepts exactly two values for `role`: `user` and `managed`. An Enterprise Admin API key whose only scope is `write:members` covers the plain case, which is `role: "user"` with no groups attached. In the Python SDK:

```python
client = anthropic.Anthropic()

invite = client.organization.invites.create(
    email="newhire@example.com",
    role="user",
)
```

Two choices go beyond that scope. Setting `role` to `"managed"` requires `write:rbac_groups` in addition, and so does passing a non-empty `rbac_group_ids` list of groups to assign on acceptance. The picker can offer `managed` only if the tool uses a key that carries both scopes.